**Holding a GKE cluster at its version until the `v1beta1` migration**

An operator of Claude Managed Agents sandboxes on GKE (the `cma-sandboxes` Helm chart) may need the cluster to stay where it is until the releases have moved to the `v1beta1` Agent Sandbox API. How strict the hold must be depends on the version. Clusters on 1.37 or on a 1.36 patch before 1.36.3-gke.1767000 require "no upgrades", limited to 90 days. Clusters on 1.35, or on 1.36.3-gke.1767000 and later 1.36 patches, are covered by "no minor upgrades". Both are forms of a GKE maintenance exclusion.